**Server defined, toolset attached: the beta flag is still required**

A Go request may already list an MCP server and its toolset, yet the MCP connector on the Claude API is a beta feature and has to be enabled explicitly. Two details do this. The call goes through the beta client method, `client.Beta.Messages.New`, and the `Betas` field of `anthropic.BetaMessageNewParams` includes the SDK's constant for the connector, `anthropic.AnthropicBetaMCPClient2025_11_20`.

```go
Betas: []anthropic.AnthropicBeta{
    anthropic.AnthropicBetaMCPClient2025_11_20,
},
```